An MCP server that wraps a push-only upstream with no event history has nothing to replay, so it should not have to pretend otherwise. It can signal this by returning `cursor: null` in place of a resume position. A server whose upstream is durable can return real cursors and so reach at-least-once delivery with replay. Both choices are valid under the Model Context Protocol Events extension (SEP-3415, created 2026-10-05, Final), which makes reliable and ordered delivery possible without requiring it of every server.